Before recommending an add-on to her colleagues, Priya, an office manager at an architecture firm, likes to know exactly what it brings into Claude. The architects travel to building sites often, and one of them has asked her to check a plugin for finding air fares.

The plugin is GoVola, and its page in the Claude marketplace answers her question under the heading "Tools". A single entry appears there:

```
search_flights
```

Priya can therefore report that GoVola lists one tool, named `search_flights`. The name fits the purpose given in the listing, which says GoVola helps people find flight offers by searching and comparing routes and prices across airlines, with alternatives that include multi-airline combos. She can confirm the tool list herself at https://claude.com/marketplace/plugins/govola, the same page that holds the "Add to Claude" link.